# Decision guide: can two people use Claude for M365 on one computer?

Claude for M365 stores its data in browser storage inside the signed-in user's operating system profile. Whether two people see each other's data depends on how they log in to the computer.

**If each person has a separate operating system account,** the sharing described below does not arise.

**If they share one operating system account,** the result differs by kind of data.

Scoped to the individual user:

- Conversations.
- Memory notes in the `claude-memory` database. The add-in uses it only with a Claude account sign-in and only when memory is on. Claude saves notes there for later conversations, such as the user's role, their feedback on Claude's work, and project details.
- The `claude-mail-style` database, which only Claude for Outlook uses, with the learned writing style, draft preferences, and scratchpad.

Shared by anyone who reaches the same store:

- Skills in `claude-local-skills`: those a user uploaded, with any bundled templates, and those Claude drafted that the user saved locally. This database follows the device profile.
- Connector registrations in `claude-mcp-gateways`, which hold client registrations plus access and refresh tokens for authorized connectors and are scoped to the connector's address.
- Crash-detection records, and conversation parts that earlier add-in versions moved out of Claude's working context.

One exception applies to connectors. An entry created while signed in to an organization that manages the add-in from the Enterprise Admin Console also carries the organization's ID and the account's ID, and the add-in uses it only while that account is signed in to that organization.

**Recommendation:** give each person their own operating system account. A single account already shares the browser profile, saved sessions, and local files, so the advice matches that for any browser-based tool.